**Q: Checking my understanding: the initiating-coverage skill wants both a DCF and comps finished before it writes the report, not just a price target?**

That's right. In Anthropic's financial-services repository, the input checklist for Task 5 (Report Assembly) verifies five things about the Task 3 valuation. The valuation analysis must be complete, a price target must be determined, and a recommendation of BUY, HOLD or SELL must be set. The DCF (discounted cash flow) analysis needs to be complete with a sensitivity table, and the comparable companies analysis needs to be complete with a statistical summary. If any of these is missing, the skill says to stop and complete that task first.